At a game studio, a developer named Kofi posts a welcome message each time someone joins a team in the company's Claude organization. One morning his bot greets an automation account as if it were a new hire.

His data comes from the Claude Compliance API activity feed, where `group_member_added` records that one or more members were added to the group named in `group_id`:

```
GET /v1/compliance/activities?activity_types[]=group_member_added
```

The optional `member_ids` array holds tagged IDs of the members added. These are user IDs, or service account IDs beginning with `svac_` when a service account was added. Kofi fixes the bot by skipping every ID that starts with `svac_`. Because a single entry can cover several members, he loops over the whole array, and because `member_ids` is optional, he also handles entries that arrive without it.